**If I send one new MCP server when updating a Managed Agents session, does it get added to the servers already there?**

No, it takes the place of all of them. With the Claude API's beta Update Session endpoint (`POST /v1/sessions/{session_id}`), `agent.mcp_servers` is an array of `BetaManagedAgentsURLMCPServerParams`, and whatever array you provide becomes the whole new list. To add a server, send the existing ones plus the new one.

Leaving the field out keeps the current list unchanged. An empty array removes every MCP server:

```json
{
  "agent": {
    "mcp_servers": []
  }
}
```

As with any `agent` update, the session must have been created from an agent or deployment reference and must not be running.